**Q: I ran `claude --continue` this morning and got the message below. Has my remote session been deleted?**

```text
Couldn't reconnect to your Remote Control session. Retry, or start a fresh session without --resume.
```

The message doesn't say that. When you resume a conversation with `claude --resume` or `claude --continue`, Claude Code reconnects to the Remote Control session recorded in that conversation. Remote Control is the link that lets claude.ai/code or the Claude mobile app reach your local session.

Here the reconnection failed for a reason that may be temporary, such as a network interruption or a server error. As a result, Claude Code can't confirm whether the remote session still exists. If the server had reported the session gone, you wouldn't see this message.